**When Claude Desktop deletes no Cowork tasks at all**

Nothing is deleted when Claude Desktop can't read the retention period for local Cowork tasks, because the app skips the check entirely. In a Claude Enterprise organization with the HIPAA configuration applied, two settings problems cause this. In one, no managed value exists, and the member's `~/.claude/settings.json` is unparseable or holds an invalid value; valid values are whole numbers of 1 or more. In the other, `managed-settings.json` can't be parsed. Either way, the setting that Claude Desktop failed to read is `cleanupPeriodDays`.